In an escape-room venue's puzzle-design tool, each incoming agent notification appends a row to a table and sets a status badge. Some rows appear twice, and a vault that was removed for good shows up as merely archived.

Both symptoms match how Claude Managed Agents webhooks (beta; Claude API and Claude Platform on AWS) are delivered. An endpoint can receive an event more than once. The top-level `event.id` is unique per event, not per delivery, so a repeated ID marks a retry that can be discarded.

Order isn't guaranteed either. A `.deleted` event can arrive ahead of the `.archived` event for the same resource, and `session.status_idled` can arrive ahead of a `session.outcome_evaluation_ended` whose outcome was produced first. The badge should therefore come from the resource fetched by `data.id`, not from arrival order. After `vault.deleted` there is no object left to fetch, so that event is final.